**Q: I'm an engineer, not a lawyer. Why can't a docket agent just calculate court deadlines reliably? It sounds like date arithmetic.**

The README for `docket-watcher`, the court-docket monitoring template in Anthropic's anthropics/claude-for-legal repository, explains that both the rule and the underlying date can shift. Court deadline rules vary by jurisdiction, court, judge and local rule. A standing order or a case-specific case management order can modify them. Judges override defaults by individual order, and local rules change.

The recorded date can also be off, because the date the clerk actually docketed service may differ from the date the docket displays. For these reasons the template treats every computed deadline as a lead, which a licensed attorney checks against the court's actual rules and any case-specific orders before docketing it.